Fatima manages a team at a property rental firm and has asked a contractor to let their Claude assistant, running on Google Cloud's Vertex AI, answer questions such as "What's the current time?" with the help of the firm's own code. She wants a whiteboard sketch of who does what before approving the work.

The feature is tool use, in which Claude asks the developer's code to run a function. The complete workflow has five steps:

1. The user asks a question requiring tool use.
2. Claude responds with a tool use block, its request to call a function.
3. The developer's code executes the requested tool function.
4. The developer's code sends a follow-up request with the tool result.
5. Claude provides a final answer using the tool output.

Steps three and four are the contractor's to build, since Claude requests the function but the firm's server runs it.